"Securely deploy servers in a matter of seconds in Tines" is the tagline of a plugin listing in the Claude marketplace on claude.com. Beneath that line sits an "Add to Claude" option, followed by a short description about building custom MCP servers. The plugin that this tagline introduces is Tines, whose marketplace page is titled with that name.